**The revocation request in Linked billing**

A revocation request is how a back end unlinks a customer in Linked billing (Claude Platform OAuth, beta). It goes to `https://auth.claude.com/v1/oauth/revoke`, carries your app's client authentication, and names its target with one of two IDs:

* `connection_id` ends that single connection. Prefer it whenever you have it.
* `user_profile_id` replaces `connection_id` and ends every connection of your app on that user profile, even one that the customer made after you stored your IDs.

A connection is the record that ties the customer's Claude organization to their user profile in your organization.